Accuracy and the protection of confidential information are the reasons a sponsor reviews a trial manuscript, and patent filing or confidentiality can lead the sponsor to ask for a delay. An example review window is 30-60 days. The primary paper is aimed for within 12 months of study completion, while exploratory and subgroup analyses appear in secondary manuscripts. This timeline and review process make up part of the Publication and Data Sharing Policy that Anthropic's clinical-trial-protocol skill, in the life-sciences repository, writes as protocol Section 10.11.